**What's the difference between `ant beta:worker` and `ant beta:environments:work`? The names are confusingly close.**

Both belong to self-hosted environments in Managed Agents, and together they drive and monitor the environment's work queue from the Anthropic CLI. They differ in the actions they offer:

| Command | Actions |
| --- | --- |
| `ant beta:worker` | `poll`, `run` |
| `ant beta:environments:work` | `stats`, `stop` |

In the second command, `work` is a subresource of `environments`, joined by a colon. Both are beta commands, so `ant` sends the right `anthropic-beta` header without any flag from you. Append `--help` to see the flags for an action:

```sh
ant beta:worker poll --help
ant beta:environments:work stop --help
```